"Claude for Nonprofits: Moving Your Workflow Beyond Chat" is a hands-on webinar from Anthropic that can be watched on demand. Its subject is what comes after chatting with Claude, and it names three things in that role: Projects, Skills and Connectors. The session shows all three on real nonprofit workflows.